**Q: Share vs. publish for a Claude skill: what's the difference, and which one gets it to the whole company?**

Publish it. On Claude Team and Enterprise plans, the two actions differ in audience and in who controls the skill afterward.

Sharing gives a skill you created to specific people or, on Enterprise plans, to groups, and you keep control of it. Skill sharing works in both chat and Cowork.

Publishing submits the skill to your organization's library so that anyone in the organization can install it, and it hands the skill over to the organization. Pick sharing for a handful of colleagues when you want to stay in charge, and publishing for organization-wide availability.